A shell script that tags product photos' captions for an online thrift store is about to switch to Claude Haiku 4.5 on Amazon Bedrock. It will run on a build machine whose command-line tools haven't been updated in a while.

The model ID matters here. Claude Haiku 4.5's inference profile ID, `global.anthropic.claude-haiku-4-5-20251001-v1:0`, contains a colon, and on the `bedrock-runtime` endpoint the ID is part of the URL path, `/model/{model-id}/invoke`. The script has cURL sign each request with AWS credentials through SigV4, using `--aws-sigv4 "aws:amz:us-west-2:bedrock"`.

For a model ID with a colon in it, use cURL 8.9.0 or later, which signs that path correctly. The developer should confirm that the build machine has at least that release and upgrade cURL if it doesn't, before changing the model ID.